A bike-share operator's support bot runs on Claude Opus 4.5 through Amazon Bedrock, as `us.anthropic.claude-opus-4-5-20251101-v1:0`. The model is marked deprecated, so the lead developer is scheduling the replacement work and is about to copy a deadline from the Claude API's retirement schedule into the team calendar.

That deadline may not be the one that applies. Anthropic's Model deprecations page defines the lifecycle terms Deprecated and Retired, but on partner-operated platforms the partner sets the lifecycle dates. Amazon Bedrock is such a platform, so its dates for a Claude model can differ from the Claude API schedule.

The date for the calendar comes from Amazon Bedrock's model lifecycle page at `https://docs.aws.amazon.com/bedrock/latest/userguide/model-lifecycle.html`, which gives the current retirement date of any model on Bedrock. That includes the other deprecated Claude models there, Claude Opus 4.1 and Claude Sonnet 4.5.